Keeping control over how long an agent's saved memory lasts is possible on the Claude API because one tool places that storage on the client side. A developer working under Legacy ZDR (legacy zero data retention), the beta EFS ZDR (Enterprise Frontier Safeguards) or HIPAA readiness can use it within any of those arrangements. It is the memory tool, included in `/v1/messages` requests as `memory`.